# Glossary: setup terms for offering ZDR to end customers on Claude Platform

These four terms come up when a company prepares to offer zero data retention (ZDR) to its own customers, called end customers. The eligibility check behind them applies to certain models. On those models, end customers who aren't eligible must get standard data retention.

**Platform Zero Data Retention terms.** The terms a company accepts under **Programs** in the Verification Portal before it can get Anthropic's eligibility list. Accepting them too early can give ZDR to end customers who aren't eligible.

**Legacy ZDR.** A prerequisite for separating eligible traffic from other traffic by workspace. To find out whether you have it, open the Data retention page (platform.claude.com/data-controls/retention) and read the setting of a new workspace. An organization that lacks Legacy ZDR has workspaces with standard data retention, and acceptance of the terms by itself leaves them that way. Such an organization asks its Anthropic account team about getting Legacy ZDR before separating any traffic.

**Linked organizations.** Organizations connected in the Verification Portal. They share a single acceptance, made in one that's on the Claude API. The acceptance reaches a linked organization when two conditions hold: it's set to **Customer use**, and it isn't HIPAA-ready.

**Non-promptable offering.** A classification that matters when end users can't direct or prompt the model. End users are the people outside your company who use your product or service. A company in this position classifies each offering in its product. Its own classification isn't enough to skip the terms: the account team has to confirm that the company has only non-promptable offerings, and then the terms aren't needed for those offerings.